# Planning the work: what each Claude API tool type leaves you to build

Estimating a tool integration starts with where the code runs, since that is the primary axis along which Claude API tools differ. It sorts them into three buckets, and the bucket determines your application's responsibilities.

| Bucket | Schema | Execution | `tool_result` written by you |
|---|---|---|---|
| User-defined (client-executed) | You write it | Your code | Yes |
| Anthropic-schema (client-executed) | Anthropic publishes it | Your code | Yes |
| Server-executed | You enable the tool in the request | Anthropic | Never |

A `tool_result` block is the block in which an application returns a tool's output to Claude.

**User-defined tools** put all three tasks on you: the schema, the code and the returned results. They are the most common case, as the vast majority of tool-use traffic goes to user-defined tools that reach application-specific logic. A shop's stock lookup is an example.

**Anthropic-schema tools** (`memory`, `bash`, `text_editor`, `computer`, `browser`) remove the schema from your list and leave execution on it. Choose them over a custom equivalent, because Claude was optimized on thousands of successful trajectories with these exact signatures, which makes its calls more reliable and its error recovery more graceful.

**Server-executed tools** (`web_search`, `web_fetch`, `code_execution`, `tool_search`) have no execution code for you to write. In a turn that calls only server tools, a loop on Anthropic's side runs the operation and feeds the output to the model before the response reaches you. That loop can stop before it completes, most often because it pauses, so the plan should include handling for a `stop_reason` of `"pause_turn"`. A turn that also calls a client tool is the other main case in which execution isn't finished when the response arrives.